# Design note: the shape of `x-mcp-header` in MCP tool schemas

**Context.** SEP-2243 (Model Context Protocol, Streamable HTTP transport, created 2026-02-04, status Final) defines `x-mcp-header`, an annotation that marks a tool parameter to be mirrored into an HTTP header. This note describes the design as accepted; the current MCP specification governs anything changed since.

**Decision 1: the author states the header name.** The name is an explicit value rather than something computed from the parameter name. Three reasons support this:

- HTTP header names ignore case, whereas JSON Schema property names are case-sensitive.
- A header name must be ASCII, but a tool parameter name may use arbitrary Unicode.
- Nested properties need no elaborate naming scheme.

**Decision 2: the annotation lives in the property's own JSON Schema.** The alternative was a separate metadata field outside the schema.

| Concern | Inside the property (chosen) | Separate metadata (not chosen) |
| - | - | - |
| Readability | The mapping sits beside the parameter it affects | Developers cross-reference two structures |
| Composition, extension, `$ref` | The annotation travels with the property definition | Complex synchronization logic is required |
| Linking header to property | Placement is the link | A mapping mechanism such as JSON Pointer or property paths must be defined, adding complexity and room for error |

**Compatibility.** Keywords that begin with `x-` are an established way to extend JSON Schema, widely used in ecosystems like OpenAPI, so tool authors and SDK developers already recognize the pattern. Existing validation keeps working, because JSON Schema validators ignore unknown keywords by default and tools unaware of `x-mcp-header` simply skip it.